**Q: I figured Claude's limit reset only unlocks once I've hit my limit. And if I use it by mistake, I can reverse it, right?**

Neither is correct. A Claude limit reset, an offer that eligible plans occasionally receive to restore usage, doesn't require you to reach a limit first. You can use it while you still have usage left, from the **Limit resets** section of Settings > Usage. Using it is final, though: once you've confirmed with "Reset for free", there is no way to undo it. When picking your moment, keep in mind that an unused reset expires on the day and time listed on the offer.